During code review, Marisol notices that her team's linter has no checks aimed at React itself, and she asks how to add some. The codebase began as the React + TypeScript + Vite template in anthropics/riv2025-long-horizon-coding-agent-demo, Anthropic's archived and unmaintained AWS re:Invent 2025 demo repository.

According to the template's README, she can install `eslint-plugin-react-x` and `eslint-plugin-react-dom` for React-specific lint rules, then wire them into `eslint.config.js`:

```js
// eslint.config.js
import reactX from 'eslint-plugin-react-x'
import reactDom from 'eslint-plugin-react-dom'

export default tseslint.config([
  globalIgnores(['dist']),
  {
    files: ['**/*.{ts,tsx}'],
    extends: [
      reactX.configs['recommended-typescript'],
      reactDom.configs.recommended,
    ],
    languageOptions: {
      parserOptions: {
        project: ['./tsconfig.node.json', './tsconfig.app.json'],
        tsconfigRootDir: import.meta.dirname,
      },
    },
  },
])
```

The packages are imported as `reactX` and `reactDom`. In the `extends` array, `reactX.configs['recommended-typescript']` enables the React rules and `reactDom.configs.recommended` enables the React DOM rules.